**I'm new to this and not sure how to phrase requests. What kinds of things would I type to use the Operations plugin for Claude?**

The Operations plugin's page in the Claude plugin marketplace gives one example prompt for each of four uses:

- Process documentation: "Document our end-to-end order fulfillment process with decision points and SLAs"
- Vendor management: "Compare proposals from three vendors and summarize trade-offs"
- Change management: "Draft a change management plan for our CRM migration"
- Capacity planning: "Analyze our current team utilization and forecast hiring needs for Q3"

All four are ordinary sentences that state the task and its subject, such as an order fulfillment process, a set of vendor proposals, a CRM migration, or Q3 hiring.